An entry of type `"fallback_message"` in `response.usage.iterations` is the dependable sign that a fallback model ran under the Claude API's beta server-side refusal fallbacks. It also appears on sticky turns, which have no `fallback` content block. The entry alone does not show success, since the fallback model can refuse too, so Python code checks `stop_reason` before trusting `response.model` as the serving model:

```python
fallback_ran = any(
    entry.type == "fallback_message" for entry in response.usage.iterations or []
)
if fallback_ran and response.stop_reason != "refusal":
    print(f"Served by {response.model}")
```

The `or []` keeps the iteration safe when `iterations` has no value.